Tomás is contributing a fix to the browser interface of the MCP Inspector itself, not to an MCP server. A normal launch serves the pre-built bundle, and he wants a development server while he works on the Inspector's code.

The `--dev` flag is meant for this. It runs the Vite dev server in place of the pre-built bundle:

```bash
mcp-inspector --web --dev
```

The `mcp-inspector` binary is a launcher that forwards arguments to one of three clients: web, CLI or TUI. The `--dev` flag belongs to the web client only, and the CLI and TUI don't define it. Since web is the default client, `mcp-inspector --dev` also works. If Tomás keeps `--web`, it has to come first, because the launcher stops parsing at the first argument it does not own.